Passed on the Security posture page can cover an automatic control whose check fails while a Completed attestation is in effect. The Compliance API response puts that control under `rating` `failed`, next to controls attested as Failed (`control_failed`), so a client may count more failures and fewer passes than the page shows. Descriptive on the page has a mismatch of its own: a manual control that nobody can attest to has `status` `attestation_not_enabled`, and the response rates it `not_attested`.